Turning a chronically ill person's daily account of how they feel into symptom patterns and doctor-ready summaries is the job of an AI health assistant called Juno. The daily conversations happen by voice or by text, and the assistant reads them alongside whatever medical history and biometrics the user has brought in. Claude powers the agents on both channels, according to the customer case study that Anthropic published about Juno.